**Our org's connectors from the claude.ai admin console disappeared in Claude Code after we locked down MCP. Shouldn't admin-approved ones survive?**

By default they don't. Deploying `managed-mcp.json`, the file that gives an administrator exclusive control of MCP servers, suppresses the claude.ai connectors Claude Code fetches itself. That covers connectors an administrator set up for the whole organization in the claude.ai admin console as well.

To have them load next to the servers in the file, add this to a managed settings source:

```json
{
  "allowAllClaudeAiMcps": true
}
```

The setting concerns only connectors that Claude Code fetches on its own. Cloud sessions and the desktop app's local and SSH sessions get their connectors by a different route.